**Q: I'm putting together a talk and Claude gave me a really great quote that sounds totally legit. It's written so confidently, so can I just drop it on a slide?**

Verify it first. Claude can display quotes that look authoritative or sound convincing but are not grounded in fact, so a confident tone tells you nothing reliable about whether the quote is real. The same caution applies beyond quotations: Claude can write things that look correct but are very mistaken. This behavior is called "hallucinating" information, and it stems from current limitations of frontier Generative AI models such as Claude. Confirm the wording somewhere other than Claude before it goes on your slide.